**Q: I don't see a status field on `anthropic_service_account`. I'm guessing the archive timestamp is how you tell that an account has been archived?**

Your guess is correct. In the Anthropic Terraform provider, the `anthropic_service_account` data source exposes `archived_at`, and if that attribute is set, the service account is archived. It sits alongside two other time attributes: `created_at`, for when the service account was created, and `updated_at`, for when it was last updated. All three are read-only Strings describing the service account, a named non-human identity in your organization.

```hcl
data "anthropic_service_account" "example" {
  service_account_id = var.service_account_id
}

output "archived_at" {
  value = data.anthropic_service_account.example.archived_at
}
```